**Q: Does the SOX testing skill in Anthropic's finance plugin come with ready-made test steps, or do I have to write my own?**

It includes ready-made steps for four control areas. The sox-testing skill, part of the finance plugin in Anthropic's knowledge-work-plugins GitHub repository, tells Claude in step 5 of its workflow to provide pre-built test step templates based on the control area chosen. The four templates cover Revenue Recognition, Procure to Pay, Financial Close and ITGC (IT general controls), and each lists five test steps. The skill accepts more control areas than these as arguments, including `payroll`, `treasury` and `inventory`, but step 5 lists templates only for those four. Workpapers it produces should be reviewed by qualified financial professionals before use in audit documentation.